Complex work can be parallelized when one agent is able to spin up other agents and direct them, a capability Anthropic calls multi-agent orchestration. Work lasting hours can proceed autonomously in long-running sessions, where a disconnection does not erase progress or outputs. Anthropic lists both capabilities among what is included in Claude Managed Agents.